`CLAUDE_CODE_EVEN_MORE_DANGEROUSLY_SKIP_PERMISSIONS`, which drops Claude Code's critical-path removal prompt in `bypassPermissions` mode (v2.1.311 or later), needs an answer from the Windows registry on Windows and in WSL, even when WSL doesn't use the registry for settings. The query can fail for the whole session in a container on a WSL2 kernel, or in WSL when Windows isn't in English or interop is off. If interop is off, turn it on. Otherwise, run those removals yourself. Set the variable only in an isolated environment whose contents you can afford to lose.